Elena knew that Claude Code's memory index was cut off at 200 lines, so she worked around the limit by packing whole paragraphs onto single lines. The file now has only 120 lines, yet notes near the bottom seem to be ignored.

The file is `MEMORY.md`, the memory index, and line count stopped being its only limit in Claude Code 2.1.83. That release, dated March 25, 2026, made the index truncate at 25KB as well as at 200 lines. A file with few but very long lines could therefore hit the size limit first.

Elena checks both numbers:

```bash
wc -l -c MEMORY.md
```

If the file is over 25KB or over 200 lines, she shortens the entries until it fits within both limits.